**Which value did you edit in the setup command?**

The external ID and role names for an Enterprise Frontier Safeguards (EFS, beta) bucket come out right when the **Connect storage** command runs exactly as shown, and an edit can make **Test setup** fail.

- **Organization ID:** Run the dialog's command again. If Terraform stops over the changed ID, follow its message about what to add. With CloudFormation and a stack name that differs from the dialog's, use the next item instead.
- **`RoleDigest`, with CloudFormation:** Open the successfully deployed stack, then check **Created time** under **Stack info** and `BucketName` under **Outputs** to determine what comes next.